The `anthropic-version` header on a Claude Platform Compliance API request has to hold an available API version. When the value is empty, or names a version that is not available, the API responds with status 400 and type `invalid_request_error`. All Compliance API endpoints return this error. Its message repeats whatever value the client sent:

```text
anthropic-version: "2026-10" is not a valid version
```

Replace the value with an available version and send the request again.